Wei's design-asset server remembers, the first time a user connects, whether the client handles files, and trusts that flag afterward. He wants a more reliable check for his Claude connector.

With the experimental MCP extension `io.modelcontextprotocol/files`, support is declared per call. Each `tools/call` request of MCP revision 2026-07-28 can declare, in `params._meta`, that the client supports `upload`, `download`, both, or neither. This `_meta` value declares both:

```json
{
  "io.modelcontextprotocol/clientCapabilities": {
    "extensions": {
      "io.modelcontextprotocol/files": { "upload": {}, "download": {} }
    }
  }
}
```

Wei should drop the stored flag and read the declaration on every call. A request of an older revision counts as declaring neither capability. If the declaration has a `revision` field whose value his server doesn't know, he treats the extension as not declared.